**Errors from `sonnet` after Claude Code 2.1.354**

An error from Sonnet 5.6 can come from a thinking setting of `disabled` or `between_tools`. Claude Code's December 21, 2026 release, 2.1.354, listed this as a breaking change for users of `sonnet`. Sonnet 5.5 accepts `between_tools`, so pinning that model is one way out, and removing the setting is the other. The place to look for the setting is the `CLAUDE_CODE_EXTRA_BODY` environment variable.